To surface a runtime measurement such as latency in a hillclimb eval report, describe it with a small object: a string id, then display text and a unit if you want them. The entry below uses all three properties, though `{ "id": "latency_s" }` alone is also valid.

```json
{ "id": "latency_s", "label": "Latency", "unit": "s" }
```

In the hillclimb/v2 `state.json` schema this shape is called `PerfField`, and entries of this type go in `perf_fields`.